**Q: I'm nervous about letting Claude Code loose on a change that spans several files. Can I see what it's going to do first?**

Press **Shift+Tab** in your Claude Code session until you see "plan." In plan mode, Claude lays out exactly what it intends to do before it touches a file, and you approve the proposal before anything changes. Shift+Tab cycles through the permission modes, which set how much Claude can do without asking, so it may take more than one press to reach "plan."

The Claude Code communications kit gives this exact advice to pilot users for their first multi-file change. It calls plan mode the fastest way to calibrate how much to trust Claude.